# Running a tool again from a button in an MCP App

A **Roll again** button in the MCP Apps quickstart repeats the dice roll from inside the MCP App, the interactive UI that the server shows in a Claude conversation. Its JavaScript keeps the arguments that arrived through `app.ontoolinput` in `lastArgs`, sends a fresh `roll_dice` request by way of the host, awaits the answer, and redraws it with the rendering function `show`. The request is made by `callServerTool` on `app`, the instance of the MCP Apps SDK's `App` client.

```js
const result = await app.callServerTool({ name: "roll_dice", arguments: lastArgs });
show(result);
```